**Q: I added an approvals policy file on my feature branch, so Claude Approvals should pick it up for my PR, right? Nothing appears.**

A copy on your feature branch isn't enough. Claude Approvals, the GitHub check that shows who still has to approve a pull request, looks for its policy file at `.claude/approvals.yml` in the repository's root, on the default branch. The file must also contain this line:

```yaml
version: 1
```

If the file isn't where Approvals looks, no **Claude Approvals** check appears, so merge it into the default branch at that path. The check can stay missing even then if nothing has happened on your pull request since the file merged. In that case, push a commit to the pull request.